**Q: I have older code for the Anthropic TypeScript SDK that uses `toolUseBlock` and passes `unrestrictedPaths` to the environment worker. Both still work as legacy names, don't they?**

Only the first one does. The anthropic-sdk-typescript repository keeps `toolUseBlock` as a `@deprecated` alias for `toolUse`, so the old name remains available while `toolUse` is the name it points to.

`unrestrictedPaths` is handled differently. On the environment worker, that option throws when it is passed. The repository's CLAUDE.md gives the reason: the option's old behavior can't be honored at all. Code that still passes `unrestrictedPaths` gets an error, so the option has to be removed from the call.